Key management service outages affect any Claude Platform workspace that uses a customer-managed key (CMEK), because that key is held in your own AWS KMS, Google Cloud KMS or Azure Key Vault. When the service can't be reached, requests may go on succeeding for up to an hour. Beyond that point, requests to the workspace fail. The remedy is to restore access to the key management service.